**Questions about order and time in Compliance API chat messages**

These answers cover Get chat messages (`GET /v1/compliance/apps/chats/{chat_id}/messages`), a Compliance API endpoint that returns the content of one claude.ai chat. Only Claude Enterprise organizations can call it, using a Compliance Access Key that has the `read:compliance_user_data` scope.

*Does the response contain only messages?*
No. The chat's metadata sits at the top level, in fields such as `id`, `name`, `created_at`, `updated_at`, `deleted_at`, `href`, `model`, `organization_uuid`, `project_id`, `user` and `tags`. The messages are in the `chat_messages` array beside them.

*Which field decides the order of `chat_messages`?*
The array is sorted by each message's `created_at`. The `order` parameter sets the direction and takes either `asc` or `desc`.

*Does `created_at` mean the same thing on every message?*
Its meaning depends on who wrote the message. A user message is stamped with the time it was sent. An assistant message is stamped with the time Claude finished generating it, so the value marks the end of the reply and not its start.

*Can a request cover a time window?*
Yes. Range bounds are accepted on both `created_at` and `updated_at`, each with the suffixes `gt`, `gte`, `lt` and `lte`. For example, `created_at.gte` sets an inclusive lower bound and `created_at.lt` sets an exclusive upper bound.

*How many messages arrive if the request names no page size?*
All of them. A request without `limit` receives the full message set in a single response.

*What is paging for, then?*
It serves very long chats. Pass `limit`, `after_id` or `before_id` to read such a chat in parts. The response carries the pagination fields `has_more`, `first_id` and `last_id`.